`~~product analytics` stands apart from the other connector categories in the design plugin of Anthropic's knowledge-work-plugins repository: it is the only one with no included MCP server, the connector that attaches a tool to the plugin. The placeholder means whatever product analytics tool the user connects. In the CONNECTORS.md table, a dash fills the included servers column for this row, while Amplitude, Mixpanel, Heap and FullStory appear as options.